**`remotes` in `server.json`**

`remotes` is the `server.json` entry that gives the remote endpoint of a Model Context Protocol (MCP) server. `server.json` is the metadata file published to the MCP Registry, which is in preview. A remote-only server, one available only at a public remote endpoint, must include `remotes` and can omit `packages`:

```json
{
  "$schema": "https://static.modelcontextprotocol.io/schemas/2025-12-11/server.schema.json",
  "name": "io.github.my-username/weather",
  "title": "Weather",
  "description": "A remote MCP server for weather information.",
  "repository": {
    "url": "https://github.com/my-username/mcp-weather-server",
    "source": "github"
  },
  "version": "1.0.0",
  "remotes": [
    {
      "type": "streamable-http",
      "url": "https://weather.example.com/mcp"
    }
  ]
}
```